**Labels can be removed but not added in Claude**

A Claude organization that can still delete entries from its list of blocked Microsoft Purview labels, but can't add any, may have lost access to the feature. Two events cause this: leaving the Claude Enterprise plan, and enabling HIPAA. After either one, the remaining entries shouldn't be counted on, since Claude may no longer block content that carries them. The feature in question is sensitivity label blocking, a beta offered on Enterprise plans and managed under "Blocked sensitivity labels" in Organization settings > Data and privacy.